Before writing the headers for a cURL call to the Claude API, a developer checks how broadly the API key is scoped. If it covers the whole organization, the request must also carry a workspace ID, which looks like `wrkspc_...`. One more check follows: is the call going to the Admin API? Those requests refuse a workspace ID header, so none is sent there. For every other request made with an organization-scoped key, the ID goes in `anthropic-workspace-id`.